A nonprofit that wants Claude to handle a specific task its own way, such as "draft a grant report in our format," can package the instructions and reference files for that task. The package is called a skill. Control over who may create, share and publish skills belongs to Owners when the organization is on a Claude Team or Enterprise plan.